A developer studying how multi-step skills are organized notices that one workflow has six separate instruction files, and asks why Claude would not simply read them all up front to see the whole picture.

The clinical-trial-protocol-skill in Anthropic's life-sciences repository explicitly tells Claude: "Do NOT pre-read subskill files". A subskill is the instruction file for one step of the workflow, and each one is loaded on demand, only when its step executes. The stated reason is that pre-reading all subskills wastes context and memory; they should load only when actually needed during execution.

The same instructions note that the workflow automatically handles resuming from existing waypoints, the JSON and markdown files in which the skill saves its analysis data. A session that finds saved progress picks up from it as part of the normal flow.